Claude for iOS asks for a permission only when a specific feature needs it. Granting access is always optional, and declining one permission leaves the other capabilities usable. Someone who refuses location access, for instance, can still have Claude draft texts and emails, which require no permissions at all. A permission decision can also be revisited at any time in the device's Settings > Claude.